**We score our prompts against a fixed test set and compare results over time. Is the Claude model behind `claude-opus-4-7` the same one from run to run?**

Yes. A Claude model ID names one pinned version of the model, so every API request that uses `claude-opus-4-7` reaches the same underlying model for as long as that ID exists.

Two limits apply. The guarantee covers model IDs only. The Claude API also accepts short convenience aliases for some earlier models, such as `claude-haiku-4-5`, and those fall outside it, so use the dated `claude-haiku-4-5-20251001` for that model. Also, the serving infrastructure around a pinned model can change, which occasionally causes minor differences in behavior even though the weights are fixed.